"Please continue", sent as a new user message, is the last-resort fix for an empty `end_turn` response in the Claude Messages API. Correct the message structure first, with no text right after tool results. A plain retry fails because Claude has already decided that it is done. In the Python SDK, with `client`, `messages`, and `response` from the previous call:

```python
if response.stop_reason == "end_turn" and not response.content:
    messages.append({"role": "user", "content": "Please continue"})
    response = client.messages.create(
        model="claude-opus-5-6", max_tokens=1024, messages=messages
    )
```

Skip this prompt if you use async tools and a tool call is still running.